# Design note: why Claude Code's reviewer starts from a clean context

A long Claude Code session carries everything it has read and decided. That accumulated history, the session's context, is exactly what you don't want in a reviewer. The session that produced a change and then explained it is often not the best judge of the result, and its succinct report may cover many altered files. The recommended habit is to look over every change yourself before keeping it and then have Claude review it again without the session's history.

The `/code-review` command is built for that second review, which takes place before a commit.

- **It has no session history.** The change is reviewed in a clean context.
- **It reports and does not edit.** Nothing is modified unless you ask.
- **It runs in the background.** A review lasts from seconds to a few minutes, and its findings arrive in the conversation at the end.
- **It consumes usage.** A review counts like any other task, so it is best reserved for changes that deserve a second look.

The slash command is not the only way in. Claude can start the same review from a request in plain words:

```
Review the changes you just made. Report problems; don't fix anything yet.
```

After sending such a request, check what happened. If Claude answered inline instead of starting a review, run the command directly:

```
/code-review
```